**Questions and answers for people who automate Claude for Government**

**Why does my directory sync call return only 1,000 users when I sent no `count`?**
That is the ceiling. Release 2026.11.12.1 made a breaking change to directory sync (SCIM) so that the `/Users` and `/Groups` lists return at most 1,000 records per request, whether or not `count` is sent.

**The `groups` attribute is gone from `/Users` responses. Did members lose their groups?**
They didn't. Release 2026.11.12.1 left `groups` out of those responses, and both group membership and group mappings were unaffected.

**Must a Compliance API request say how far back to look?**
It no longer has to. Release 2026.11.19.1 made the lower time bound optional on this API for activity events. Leave it out, and the request spans the 30 days the API serves.

**An admin script that worked before release 2026.11.19.1 now fails. What happened?**
Check whether it calls an undocumented admin route, because that release removed a few of them as a breaking change. Documented APIs and the Admin Console weren't changed by the removal. If the script does depend on such a route, contact your Anthropic representative.

**Is there an API for usage and cost by member?**
Yes. The Analytics API, added in beta in release 2026.11.10.2, returns an organization's usage and estimated cost down to the individual member, including names and email addresses.

**Why can't I use the Analytics API yet?**
It starts off. An owner or tenant administrator has to turn on **Analytics API** under Config > Admin Console.